SEP-1862 is titled "Tool Resolution (preflight checks)", and SEP-1913 is titled "Trust and Sensitivity Annotations". Both are SEPs, proposals to change the Model Context Protocol (MCP) specification, and both had Draft status as of the Tool Annotations Interest Group charter dated 2026-04-20. The two appear on that group's initial discussion agenda, which is not exhaustive and will evolve as new areas of interest are identified.